A startup's general counsel hears that a former engineer carried notes about the company's model architecture to a competitor. She needs to know what to examine before escalating.

The infringement-triage skill in the ip-legal plugin, from Anthropic's claude-for-legal repository, gives almost this exact case as an example:

```
/ip-legal:infringement-triage "former engineer took notes on our model architecture to a competitor — possible trade secret?"
```

In trade secret matters the skill has Claude walk three factors: secrecy, reasonable measures and misappropriation. It also raises two flags, one for preemption and one for reverse engineering.

The result shows which factors cut toward her company as the senior party, which cut toward the accused, and which are mixed. It is a triage rather than a finding, so whether a trade secret was misappropriated remains her judgment as the attorney.